**Leading indicator for the Stage 6 monitoring loop**

The leading indicator for the monitoring loop in Stage 6 (Maintain) of the AI-native SDLC playbook is the time from a control-band breach to an intent.md in the triage queue. A control band is a range around a metric's normal level, and intent.md is Claude's written finding. The figure is compared with the old time from incident to post-mortem action. The breach timestamp and the tier of the incident come from the detection script's log.